Two repositories with nearly identical names turn up when a graduate student searches for Sierra's benchmark of agents that use tools. To add to her confusion, she has seen the numbers 2 and 3 attached to it. Which one should she clone?

The τ-bench setup guide for Anthropic's Picking the Right Model workshop settles it. The maintained repository is `sierra-research/tau2-bench`, and Sierra marks the original `tau-bench` repository as outdated.

```bash
git clone https://github.com/sierra-research/tau2-bench
```

Despite the 2 in the repository name, cloning it brings the current τ³ task set, with fixed airline and retail domains. The command-line tool has kept its name and is still called `tau2`. So the student clones `tau2-bench`, receives the τ³ tasks, and runs them with the `tau2` command.